An accounts payable supervisor at a Korean insurer hears that several departments want to start using Anthropic's AI. Her concern is paperwork: how many agreements and bills this would create, and in which currency they would arrive.

Buying through the reseller program for the Claude Partner Network keeps the count low. Anthropic lists simple invoicing as one of the program's features: partners sell Claude directly to their customers through one contract and one invoice, in their local currency. This follows from the reseller's role, which is to sell Claude and hold the commercial relationship with the customer.

For the supervisor, that would mean a single contract and a single invoice from the reseller, in won. The program launched in Japan and Korea, and its Korean launch partners were Samsung SDS, LG CNS, Megazone Cloud and SK AX.